# Guide: telling where a member's spend limit comes from

An administrator of a Claude Enterprise organization who wants to know why a member has a particular cap should call the Claude API's List Effective Spend Limits endpoint (`GET /v1/organizations/spend_limits/effective`, beta organization API) and read each row's `source` field. That field is the scope from which the effective limit was inherited. The row's `scope` field uses the same seven object types.

| `type` | Extra field |
|---|---|
| `user` | `user_id` |
| `seat_tier` | `seat_tier` |
| `rbac_group` | `rbac_group_id` |
| `organization_service` | `service` |
| `organization` | none |
| `workspace` | `workspace_id` |
| `usage_tier` | none |

**If the type is `user`,** the limit is the member's own per-user limit. Check `auto_raise` next, because this is the only case in which it can be non-null. A value there means that an automatically approved spend-limit increase request set the limit named by `spend_limit_id`, and `spend_limit_increase_request_id` gives that request's `slir_...` ID.

**If the type is anything else,** the limit is not the member's own, and `auto_raise` is `null`.

**The last two types describe Claude Console organizations,** which this endpoint does not support, although they belong to the set of scope shapes. A `workspace` scope selects one workspace of a Console organization. A `usage_tier` scope is the monthly spend cap that Anthropic sets for a Console organization from its usage tier, or a higher cap that Anthropic granted. It is read-only. Its `created_at` and `updated_at` both hold the organization's creation time, so an unchanged `updated_at` does not show that `amount` is unchanged.